**The add-on isn't available, and the deck is due**

Hannah, a sales enablement manager at an insurance technology firm, heard from a colleague that Claude has a ready-made helper for competitor write-ups. She can't add it, because her IT admin controls which plugins staff get and hasn't released this one. Her comparison deck is due Friday.

She doesn't need to wait. The Marketing plugin and its `/competitive-brief` skill are a convenient starting point in Claude Cowork, but they are optional for this task. Hannah skips the plugin, gives Claude her files and sends an ordinary prompt:

```
Here's the competitor's site, pricing page, and recent announcements, plus our positioning doc. Build a structured comparison: where we win, where they win, and where it's a draw. Output a PowerPoint deck for sales and an Excel workbook with the feature-by-feature matrix.
```

This prompt works whether or not the plugin is installed.